**Q: My custom skill for Claude worked the one time I tried it in a notebook. Anything else to do before I put it into production?**

Three things, following the Claude Cookbook's design principles for custom skills.

First, test it. The guidance is to always test a skill before production deployment, and the recommended folder layout includes a `tests/` directory for unit tests of the skill's scripts.

Second, review error handling. Scripts inside the skill should handle edge cases gracefully, so try them on unusual inputs as well as the case that already worked.

Third, put the skill's files under version control. Git is the recommended tool for tracking changes to a skill, which gives you a record of what was edited and when.